Enhancing a specialist's judgment rather than replacing it is how one unnamed clinical abstractor at Carta Healthcare characterized the company's software. Abstractors turn patient records into registry-ready data, and the platform shows them the supporting evidence and Claude's rationale for every data point it extracts, so they can validate findings. The abstractor's statement, quoted in Anthropic's April 8, 2026 article on the company, names the product: "Lighthouse doesn't replace my judgment. It enhances it."